The `diagnostics` attribute on a Claude API Python SDK response reports the cache diagnostics comparison with the previous request. Take `r2`, a response whose request passed a previous response's `id` as `previous_message_id`. A value of `None` means no divergence was detected. An object whose `cache_miss_reason` is `None` means the comparison is still pending. In any other case, `cache_miss_reason.type` gives the cache miss reason.

```python
diagnostics = r2.diagnostics
if diagnostics is None:
    print("No divergence detected.")
elif diagnostics.cache_miss_reason is None:
    print("Comparison still pending.")
else:
    print(f"cache_miss_reason: {diagnostics.cache_miss_reason.type}")
```